An engineer building an agent with custom tools is tired of pasting the same event-handling code into every script, and asks whether the shared helper in the Claude Managed Agents cookbooks (anthropics/claude-cookbooks) can replace it.

That helper is `utilities.stream_until_end_turn`. The streaming event loop is walked through line by line in `CMA_iterate_fix_failing_tests.ipynb` and then factored into this helper, so that other notebooks can import it instead of repeating the `match ev.type:` block.

For his agent, though, the helper is not enough. Custom-tool agents need to handle `requires_action` idle bounces in addition to `end_turn`, and the helper doesn't cover those bounces. This is why two notebooks are exceptions and keep the loop inline: `CMA_gate_human_in_the_loop.ipynb` and `CMA_with_mongodb_atlas.ipynb`. He should read the iterate notebook to understand the loop, then model his own inline version on those two.